**Q: I assume the checks in the How We Claude Code todo app can run from a terminal, without me opening the dashboard. Is that true?**

That is correct. The `phase-3-verify` project in Anthropic's How We Claude Code workshop (repository anthropics/cwc-workshops) has two commands for checking from the command line, available after `bun install`:

```sh
bun run verify       # run the verification matrix headlessly
bun run typecheck
```

`bun run verify` runs the project's verification matrix headlessly, meaning without a visible interface. `bun run typecheck` is a separate command that runs the type check. The browser dashboard is another route: `bun run dev` serves the todo app on http://localhost:5199 with the dashboard at `/verify`.